**How to Run a Career Exploration Session with Claude**

This procedure follows the career exploration and self-discovery exercise from "AI in career planning," a lesson in Claude Academy's AI Fluency for Students course. It takes place in a conversation with Claude or another AI of your choice. The estimated time is 15 minutes, which is only a guideline, so there is no need to rush.

1. **Set up the conversation.** Share your academic background and any work experience. If you wrote a background document in lesson 1 of the course, you can reuse it. Explain that you are exploring career options and want help researching and reflecting. Stress that you want to discover what is right for you and that the AI should not decide.
2. **Gather information.** Ask the AI to help you research:
   - careers that use skills similar to your major in different ways
   - emerging roles in your field of interest over the next 5-10 years
   - real salary progressions and job market demand in your target locations
   - the day-to-day realities of roles you are considering
   - the multiple paths people have taken to positions you find interesting
3. **Reflect.** Reverse the direction and have the AI ask you questions about yourself.
4. **Create your career map.** The career map is the record that closes the exercise. Ask the AI to summarize potential paths based on the discussion. Identify 2-3 roles that genuinely interest you, note the skill gaps between where you are and where you want to be, and save the exploration for reference.